Once a concertgoer's order is found, a ticketing support bot on `claude-sonnet-5-6` receives a seat-exchange tool through a `role: "system"` message in `messages`. The team wants that tool to remain available after the turn that added it has been folded into a summary.

Compaction on the Claude API (beta, `compact-2026-09-04`) summarizes such mid-conversation system messages with everything else, yet their tool changes can carry over. Add the `inline-tools-2026-09-15` beta header to the compaction request, and the compaction block that comes back records those changes in a field named `tool_changes`.

The header isn't a one-time switch. Every request that includes the block has to carry `inline-tools-2026-09-15` too, and the block must be returned unmodified. Only tool changes are recorded like this: text instructions and per-message effort levels from summarized system messages still stop applying.